A gym manager has a CSV of member visits and cancellations. She has been guessing who will quit by coloring spreadsheet rows, and she has never written a line of code.

With code execution and file creation, Claude can build a machine learning model from her data. She uploads the CSV, which can be up to 30MB, names the outcome to predict (cancellation) and asks for a report summarizing the work and findings. Claude uses Python to train a model on the data in its sandboxed computing environment. It then explains what it did, including the quality of the model and the results, so she can judge how far to rely on the predictions.

The feature is available on Free, Pro, Max, Ultra, Team and Enterprise plans. On Team and Enterprise plans, an organization owner can disable it in organization settings.